A systems administrator, Fatima, sets several environment variables for Claude Code through managed settings and names a launcher that processes should go through. She wants staff plugins unable to undo either choice, while still letting them set variables of their own.

Claude Code's built-in sec-default mod does this by pinning variables at the `env.set` event. It pins any variable that managed settings set in `env`, matching its name in any case. It pins `CLAUDE_CODE_PROCESS_WRAPPER` where managed settings name a launcher with `processWrapper`. It also pins the variables that decide where a model request goes, what signs it and what is merged into its body.

When a `user`-tier caller, meaning a plugin a person installed, sets or unsets a pinned variable, sec-default refuses it by name. A built-in's write continues past the user tier. Any variable that is not pinned remains a person's plugin's to set.